Open-ended problems, decisions that must be made dynamically, and complex processes of many steps with no route fixed ahead of time are the areas where AI agents could scale a company's operations beyond what existing automation can reach. That argument comes from "Building Effective AI Agents," a guide by Anthropic, whose executive summary opens by setting two technologies side by side: generative AI, it says, "answers questions," while AI agents "solve problems."